**How an owner's override appears to API clients**

An organization owner opens claude.ai and allows a plugin version whose content scan failed. A member whose custom role can manage **Libraries** could do the same. A client of the Claude Enterprise Plugins API gets no indication in the response that this happened. The failed scan's `reason` can carry over, but the result can now look the same as an ordinary warning: a `content_scan` of `completed` with `warn`.